An analyst who must work through a large volume of financial information and then deliver analytical outputs is the user best served by Anthropic's finance-focused solution. Three kinds of work are covered: research, analysis and documentation. In practice that means help finishing research tasks, constructing financial models and writing investment documents. The name of this solution is Claude for Financial Services.